Lena builds software for a legal tech startup and wants to embed a community-written Claude skill in the product that her company sells. She has two doubts: whether its license suits that use, and whether the statutes bundled with it are still current.

Two gates in the `legal-builder-hub` plugin, part of Anthropic's Claude for Legal repository, match those doubts. The license gate applies a policy that depends on deployment context, of which there are three: personal, firm-internal and product-embedding. Lena's plan falls under product-embedding, while a lawyer trying the same skill alone would be in the personal context.

The freshness gate tracks whether bundled reference content, meaning regulations, statutes and procedures, has passed its verification window. If it has, the warning comes at invocation, so Lena sees it at the moment the skill is used.